The standard announcement in the Claude Code communications kit is the message intended for an org-wide rollout, and it comes in an email format and a Slack/Teams format. It does four jobs. It explains what Claude Code is, gets readers running in two minutes, hands them one concrete task to try, and answers "where does my code go?" before anyone has to ask. Like the rest of the kit, it is draft copy to be rewritten before sending.